Leaving an employer affects course history differently depending on where it lives. On a personal Claude account, it goes with you. On a company-managed account you are about to lose, it cannot be moved, since account merging across different emails is unsupported, although any completion badges you have shared remain verifiable through their public links. Claude Academy ties learning to the Claude account, not the email address, and currently offers no transfer.